**Monitor commands and `userConfig` in Claude Code plugins**

A monitor command, declared under `experimental.monitors` or in `monitors/monitors.json`, is a shell command that Claude Code runs for a plugin as a persistent background process. Claude Code can't pass the plugin's `userConfig` values, the settings it prompts the user for, to that command. A `${user_config.*}` reference in it is rejected, and the monitor process doesn't receive `CLAUDE_PLUGIN_OPTION_<KEY>` variables. The monitor script has to obtain the value on its own.